Fearing that summaries add extra charges, the author of a harbor ship-movement digest on Claude Haiku 5.5 lets each conversation grow untouched and resends all of it on every request.

Compaction at a token threshold on the Messages API, which summarizes earlier turns once the prompt reaches a trigger, was cheaper at every setting that Anthropic measured. On October 21, 2026, 45-request sessions on Claude Haiku 5.5 cost, at list prices:

| Setting | Cost per session |
| --- | --- |
| No compaction | $0.729 USD |
| 150,000-token trigger (default) | $0.272 USD |
| 90,000-token trigger | $0.082 USD |
| 50,000-token trigger | $0.075 USD |

One caution applies before the author copies these numbers into a forecast. The conversation text was filler, so the summaries were short, at 184 to 640 output tokens. The `usage` fields of the digest's own sessions give its real figures.